A sailing club's volunteer developer, Noor, built an assistant that checks conditions for members. When someone asks about a harbor missing from her data, her lookup throws an exception and the conversation dies.

In Claude API tool use, each tool request (a `tool_use` block) is answered with a `tool_result` block, so a tool with no data can still return a value. The mock tools in the Claude Cookbook notebook "Extended thinking with tool use", written in Python for Claude Sonnet 5.5 (`claude-sonnet-5-5`), work this way. The `weather` tool falls back to an error object when the city is missing from its `weather_data` dictionary:

```python
return weather_data.get(location, {"error": f"No weather data available for {location}"})
```

The `news` tool returns a placeholder when no category matches:

```python
return {"headlines": ["No news available for this topic"]}
```

Either value is serialized with `json.dumps` and sent as the result's `content`. With the same fallback in Noor's lookup, Claude still gets a tool result.